**Questions and answers about Facebook Ads by Markifact**

*What is Facebook Ads by Markifact?*
It is a plugin listed in the Claude marketplace. The opening line of its listing states the purpose: "Create, manage and report on Facebook Ads in Claude."

*Who makes it?*
Markifact is the maker. The "Made by" field of the marketplace listing names Markifact.

*Under which categories does the marketplace list it?*
Two categories are assigned to the plugin: Marketing and APIs.

*Can it produce reports?*
Reporting is one of the three activities in the plugin's stated purpose, next to creating and managing ads. The listing credits this to Markifact's Facebook Ads MCP, its name for the part that carries out the advertising work, and says that the MCP pulls Ads Manager reports with breakdowns.

*What is its developer tier?*
Facebook Ads by Markifact carries the Verified developer tier in the Claude marketplace.

*What does Verified mean?*
A plugin in the Verified tier comes from a developer whose identity Anthropic has verified. When the label appears on Facebook Ads by Markifact, it tells a Claude user that Anthropic has verified the identity of the plugin's developer.